A car-wash franchise's assistant rebuilds its function list on every message according to which branch screen is open. When a manager switches branches mid-chat, the Claude API returns a 400 `invalid_request_error` of this form: "Tool reference 'unknown_tool' not found in available tools".

The assistant uses `claude-sonnet-5` with the tool search tool, which returns `tool_reference` blocks: pointers by name that the API expands into full definitions taken from the request's `tools` array. The error means a pointer names a tool that the array lacks. Here the rebuilt list dropped a function found earlier in the chat, and the API expands references throughout the history.

Every tool that could be discovered needs a complete definition on every request:

```json
{
  "name": "my_tool",
  "description": "Full description here",
  "input_schema": { "type": "object" },
  "defer_loading": true
}
```

With `defer_loading: true`, the definition is sent but enters the context window only after discovery.